**I use the Files API a lot, but how do I narrow the listing to just one Claude Managed Agents session's files?**

Call `GET /v1/files` and filter by `scope_id`, set to the session ID. This filter requires the `managed-agents-2026-04-01` beta header, which you pass explicitly. In the Python SDK, use the list method under `client.beta`:

```python
files = client.beta.files.list(
    scope_id="sesn_abc123",
    betas=["managed-agents-2026-04-01"],
)
for file in files:
    print(file.id, file.filename)
```

The CLI command is `ant beta:files list`. Other SDKs spell the filter differently: `scopeId` in Java, `scopeID` in PHP, and `ScopeID` in C# and Go. The results include files that the agent has written to `/mnt/session/outputs/`, once their uploads finish.